`amount` is the field that holds the size of a spend limit in the response of List Spend Limits (`GET /v1/organizations/spend_limits`), a beta Claude API endpoint. When it is not null, it is a non-negative integer written as a decimal string in the minor unit of `currency`. The `currency` field is the ISO 4217 code of the organization's billing currency. For USD the minor unit is cents, so these fields mean $500.00:

```json
{
  "amount": "50000",
  "currency": "USD"
}
```